**Our Claude Code runner VMs have sshd running. Is there anything I should change for the runner's account?**

Yes, deny that user in the SSH server. The example systemd unit for a Claude Code self-hosted runner behind the self-hosted Agent Proxy (public beta) runs as `claude`, so on Debian or Ubuntu you add a configuration file that blocks this user:

```bash
echo 'DenyUsers claude' | sudo tee /etc/ssh/sshd_config.d/claude-runner.conf
```

The step applies only when the VM runs an SSH server. Make the change while building the VM image, where it belongs together with the `claude` user, the egress rule, Claude Code, the proxy's CAs and the runner unit.